The Raindrop MCP server, available through the Claude marketplace, includes tools for evals and datasets. On the eval side, the names are `create_eval`, `create_eval_suite`, `compare_eval_runs`, `delete_eval`, `delete_eval_runs`, `clear_eval_label`, and `export_eval_labels`. Two more cover datasets: `create_dataset` and `add_dataset_rows`. These are among the tools a coding assistant gains once Raindrop is connected.